A bootcamp student, Amara, has her MCP client halfway through login. The authorization server accepted the web address she uses as her app's ID, and she wonders whether she needs a different ID to get a token.

She doesn't. Her app uses a Client ID Metadata Document, a JSON description hosted at the HTTPS URL that serves as `client_id`. In the Model Context Protocol proposal SEP-991, created 2025-07-07, successful validation leads the authorization server to show the user a consent page with the `client_name`. When the user approves, the server sends an authorization code via the `redirect_uri`. The client exchanges that code for an access token using the same URL:

```
client_id=https://app.example.com/oauth/metadata.json
```

Amara's client then sends MCP requests to the MCP server with the access token. SEP-991 preserves the accepted design, and the current MCP specification is authoritative.